One or two good results out of ten is the ratio that Anthropic product designer Nate Parrott expects from a batch of design options, and he considers it acceptable that most will miss. He therefore requests ten, picks what works, and asks Claude to blend the picks, for instance by saying he likes option B and a little of option D, then adding, "Give me five riffs that smoosh those together." Parrott recommended this remixing approach for Claude Design in an article dated July 24, 2026.